The same `null` carries different weight depending on which Claude Enterprise Spend Limits API row it appears on. Look at a member's effective row and it signals no spend limit whatsoever. Follow a `spend_limit_id` to the configured row instead, and it merely reports the absence of a numeric limit, leaving open whether the member is unlimited or held to included usage. That weaker reading applies to responses from `GET /v1/organizations/spend_limits/{id}`, so settle the question from the effective row.